Oskar's authorization server for a fleet-maintenance product lists `private_key_jwt`, and he wants Claude to use the confidential version of its client when administrators run one-click setup. His plan is to stop accepting the current client tonight.

That order is wrong for express admin setup, the recommended way to register a trusted issuer in Enterprise Managed Auth on Claude Team and Enterprise plans. During the setup, his server grants Claude the `ema_issuer:manage` scope, which turns the feature on and sets the trusted issuer for one customer workspace.

To ask that Claude use the `/confidential_client` form of `https://claude.ai/oauth/mcp-oauth-client-metadata` for this setup, Oskar emails `mcp-review@anthropic.com` and includes his issuer URL. Until Anthropic confirms the change, his server must keep granting `ema_issuer:manage` to the client that Claude uses today.